While debugging a tutoring app, Kwame wonders whether the model saw exactly what his code sent, or whether the API altered something along the way. He needs a record he can read.

The Claude beta Messages API has a list named `input_transformations` for this. Each entry is a `BetaInputTransformation`, which takes one of two forms: `BetaThinkingDroppedInputTransformation` or `BetaThinkingMismatchAllowedInputTransformation`.

An entry records one of two situations. It can describe a change the API made to the request's input before showing it to the model. It can also describe a block that failed a binding check and was still shown to the model unchanged. The entry's `type` field says which.

Kwame should not treat every entry as proof that his input was modified, since some entries mark a block that went through unchanged. He reads `type` on each entry and logs the two cases separately.